A project manager at an events company must split a desktop video feature into tickets. The app is written in Electron and will embed Zoom meetings, and she needs to know the stages the code passes through so that none is forgotten.

The `zoom-meeting-sdk-electron` skill, part of the partner-built Zoom plugin in Anthropic's knowledge-work-plugins repository, gives the lifecycle of a Zoom Meeting SDK Electron app in five stages:

```
init -> auth -> join/start -> in-meeting -> cleanup
```

Initialization comes first and authentication second. The app then joins or starts a meeting, runs through the in-meeting stage, and ends with cleanup. She can write one ticket per stage in that order. The skill puts its Lifecycle Workflow document, `concepts/lifecycle-workflow.md`, first in its main "Start Here" list, so that is the file her developers would open first.